# Worked example: getting an npm install of Claude Code running in WSL

Priya has installed Claude Code with `npm install -g` inside WSL (Windows Subsystem for Linux). She also does Windows development and keeps nvm on both systems.

**First error.** Typing `claude` returns `exec: node: not found`. She runs `which npm` and `which node` and sees a path under `/mnt/c/`, the mark of a Windows binary. A Linux path would start with `/usr/`. Her WSL environment is using the Windows Node.js, so she needs a Linux Node, from either the distribution's package manager or `nvm`. She picks `nvm`.

**Second problem.** Switching Node versions fails. WSL imports the Windows PATH by default, which lets the Windows nvm take priority, and the usual cause applies: her shell hasn't loaded nvm. `source ~/.nvm/nvm.sh` fixes the open terminal. For later sessions she adds the loader to `~/.zshrc` (bash users would edit `~/.bashrc`):

```bash
export NVM_DIR="$HOME/.nvm"
[ -s "$NVM_DIR/nvm.sh" ] && \. "$NVM_DIR/nvm.sh"
[ -s "$NVM_DIR/bash_completion" ] && \. "$NVM_DIR/bash_completion"
```

**Third error.** She reinstalls, npm finishes, and `claude` reports that its native binary is not installed. `npm --version` shows a version starting with `12`. npm 12 and later skip install scripts by default, including the postinstall step that puts the binary in place. After confirming that her organization doesn't restrict install scripts, she closes Claude Code and reruns the global install:

```bash
npm i -g @anthropic-ai/claude-code --allow-scripts=@anthropic-ai/claude-code
```

**If npm permissions had blocked her.** For npm-specific permission errors on a previous npm install, the answer is the native installer, `curl -fsSL https://claude.ai/install.sh | bash`. A permission failure from the native installer itself suggests a target directory that isn't writable.